**Starting over after a change of role**

Nadia moved from sales to procurement, and Claude keeps applying habits from her old job. Correcting them one at a time is slow, and she wants a clean slate on her laptop.

Claude Desktop on third-party (3P) offers **Reset memory** in version 7.37095.0 or later, where sessions run on the device. She opens **Settings > Your Claude**, turns off **Use memory in sessions**, and selects **Reset memory** when the app asks. The app turns memory off and deletes the notes that Claude uses in tasks, chats, and projects on that device.

The `CLAUDE.md` instructions file survives the reset, and so do notes that Claude saved on that device for a different organization. Sessions she started earlier also keep what Claude already read from the deleted notes, and Claude can save it again if she turns memory back on.